A toxicology scientist is comparing public sequencing studies from human, mouse and rat samples, with a yeast dataset as a side project. He needs to know which reference each species will be matched to by default.

In its GEO/SRA workflow, the nextflow-development skill of Anthropic's bio-research plugin detects a study's organism and auto-suggests a reference genome for it. Homo sapiens gets GRCh38, Mus musculus gets GRCm39, and Rattus norvegicus gets Rnor_6.0. For Saccharomyces cerevisiae the suggestion is R64-1-1, noted as yeast S288C. These names are what an nf-core command takes after `--genome`, as in `--genome R64-1-1`. The guide's table covers common organisms only, and the full list lives in `scripts/config/genomes.yaml`. The guide also asks him to confirm that the suggested genome is correct for his organism before running a pipeline.